**Q: Extensions sit outside the core MCP spec, so I figured security practices were more of a suggestion for them. Am I wrong?**

Yes, they are mandatory. SEP-2133 (created 2025-01-21) requires that Model Context Protocol extensions MUST implement all related security best practices in the area that they extend. An extension is optional in the sense that nobody is obliged to implement it, but the extension itself carries this MUST-level obligation. The scope follows the area being extended: an extension that deals with authentication, for instance, has to implement the security best practices related to authentication.

As a Final proposal, SEP-2133 preserves the design as it was accepted, and the current MCP specification is the authority on today's requirements.